**A hook that shows up only after a skill is used**

In a Claude Code session where nobody has invoked a particular skill yet, `/hooks` (the list of active hook configurations) may lack a hook you know you defined. Once you invoke the skill, or ask Claude to invoke it, rerunning `/hooks` can reveal the hook. That pattern belongs to hooks defined in a skill's frontmatter. If invoking the skill makes no difference, check whether the frontmatter failed to parse and whether one of the limits on skill hooks applies.